Claude Code 0.2.36 added two commands for setting up MCP servers in Anthropic's terminal coding tool. The first imported MCP servers from Claude Desktop:

```bash
claude mcp add-from-claude-desktop
```

The second added an MCP server written as a JSON string, taking the two arguments shown in its usage form:

```bash
claude mcp add-json <n> <json>
```